# Who to ask when a detail on your Claude for Government account is wrong

The **Account** tab, which every Claude for Government account holder can open, shows your sign-in identity and the access granted to you. None of it can be edited there, so each correction goes to someone else. Pick the contact by the kind of error.

**Is your name or email address wrong?** The **Email** field holds the address you sign in with. Both your name and your email come from your agency's directory, so the request belongs with the team that runs your agency's identity provider or directory.

**Are you in the wrong organization?** The **Organization** field names the organization you belong to within your agency's tenant. Users cannot move themselves between organizations. Start with your organization's owner, who can pass the request on to a tenant administrator.

**Is your role wrong?** **Role** describes what you are allowed to manage, and its value is User, Owner, or Primary Owner. Take the question to your organization's owner.

**Is your seat tier wrong?** **Seat tier** sets the amount of Claude usage you get, which is displayed on the **Usage** tab, and the Claude models you may use. Your organization's owner handles this one as well.

| Wrong field | First contact |
| - | - |
| Email | Identity provider or directory team |
| Organization | Organization's owner, who can pass it to a tenant administrator |
| Role | Organization's owner |
| Seat tier | Organization's owner |

Three of the four fields start with the owner, and Email is the exception.